**How are `fingerprint` and `key_hash` derived? I'd like to recompute them rather than believe the JSON.**

Both come from the key bytes alone. For a `log_keys` entry of the Access Transparency transparency log (beta, Compliance API), hash the DER `SubjectPublicKeyInfo` with SHA-256. In Python:

```python
import base64, hashlib

der = base64.b64decode(entry["public_key"])
fingerprint = hashlib.sha256(der).hexdigest()  # 64 lowercase hex digits
key_hash = fingerprint[:8]                     # first 4 bytes
```

The short value only selects which key goes with a checkpoint's signature line; it does not identify the key. This is the rule of the ECDSA note-verifier encoding, so the origin (the log's name) has no effect on `key_hash`. The Ed25519 key ID in the base signed-note format does depend on the name, and that formula is not used here.